People come and go on a theater production as it moves from design to rehearsal. The stage manager keeps shared files in Zoom and asks whether the Claude connection has tools for handling who collaborates on a file.

It has four. The Zoom for Claude connector, listed in the Claude marketplace, includes these canvas collaborator tools:

```
canvas_add_file_collaborators
canvas_list_file_collaborators
canvas_modify_file_collaborator_role
canvas_remove_file_collaborator
```

All four begin with `canvas_`, and their names cover adding collaborators, listing them, modifying a collaborator's role, and removing a collaborator. Those actions map onto her situation: a new lighting designer joins, she checks who is on a file, an assistant's role changes, a departing crew member comes off. The spelling differs between them. The add and list tools use the plural `collaborators`, while the modify and remove tools use the singular `collaborator`.